To find out why cached tool definitions and a cached system prompt stopped hitting on the Claude API, compare two things across the requests. Check the thinking settings first: on some models, altering `thinking.type` or `budget_tokens` can cause this miss. Then check effort. Claude Opus 5, Claude Sonnet 5, Claude Fable 5, Claude Mythos 5 and earlier models can lose cached tools and system prompt when top-level effort changes. Other Claude models keep them through that change, with only the cached messages at risk.